Two administrators at a research lab have each written a list of where @Claude may and may not connect. One list allows a certain site and the other blocks it, and both lists cover the same Slack channel. They want to know which decision holds.

Each list is the set of network rules in an identity profile, a named, reusable bundle of policy for @Claude. Rules are ordered allow/deny entries for outbound network access, matched on host, path, and port. The `config-guide` skill of the claude-tag-troubleshoot plugin explains that when several profiles apply to the same session, their rules are "merged into a single ordered list", and the first matching rule wins for each request. The outcome depends on position in the merged list: the request is allowed if the allow entry matches first, and it is denied if the deny entry matches first.